**Q: I assume I have to type a slash command to get a list of acquirers out of the Investment Banking plugin in anthropics/financial-services. Is that the only way in?**

A: No, ordinary phrasing works as a trigger too. The buyer-list skill in that plugin triggers on six phrases: "buyer list", "buyer universe", "potential acquirers", "who would buy this", "strategic buyers" or "financial sponsors". The plugin also offers a command that produces a strategic and financial buyer universe, with the company name in place of the bracketed word:

```
/buyer-list [company]
```

You therefore have two routes: a request containing one of the trigger phrases, or the `/buyer-list [company]` command.